# Code review: the permission list for a chat backend on Claude Platform on AWS

A backend on Claude Platform on AWS starts sessions, sends user events, streams replies and archives finished threads. The author proposed these IAM actions:

```text
aws-external-anthropic:CreateSession
aws-external-anthropic:ListSessions
aws-external-anthropic:ArchiveSession
```

**Comment 1: events cannot be sent.** `CreateSession` authorizes `POST /v1/sessions` and nothing further. Writing to an existing session needs `UpdateSession`, which has six routes:

```text
POST   /v1/sessions/{id}
POST   /v1/sessions/{id}/events
POST   /v1/sessions/{id}/resources
POST   /v1/sessions/{id}/resources/{id}
DELETE /v1/sessions/{id}/resources/{id}
POST   /v1/sessions/{id}/threads/{id}/archive
```

**Comment 2: the archive action is the wrong one.** `ArchiveSession` covers `POST /v1/sessions/{id}/archive`, the whole session. Thread archiving is the last route above. Drop `ArchiveSession` unless entire sessions get archived.

**Comment 3: streaming is not authorized.** `ListSessions` is only `GET /v1/sessions`. Add `GetSession`, which covers `GET /v1/sessions/{id}` and its subpaths `/events`, `/events/stream`, `/resources`, `/resources/{id}`, `/threads`, `/threads/{id}`, `/threads/{id}/events` and `/threads/{id}/stream`. It exposes conversation history, thread events included.

**Comment 4: omitting `DeleteSession` is right.** The backend never calls `DELETE /v1/sessions/{id}`.

**Comment 5: the off switch needs work.** The author plans to pause the backend by denying `Create*`, `Delete*` and `Archive*`. Events, resource additions and deletions, and thread archiving would continue. Deny `CreateSession`, `UpdateSession`, `ArchiveSession` and `DeleteSession` to block every write route under `/v1/sessions`. Even then, a principal with `ProcessEnvironmentWork` can stop a session that runs in a self-hosted environment.